A museum group remains a customer of an audio-guide writing service but has dropped to the basic plan. The service's developer wants the group's record kept and its special status switched off, and finds a removal request described only for a different program.

That request is the right one. To end Enterprise Frontier Safeguards (EFS) on Claude Platform while keeping the customer's user profile, the service first moves the customer's traffic off EFS, then removes the eligibility mark. There are two ways to remove it: turn off **EFS eligible** on the user profile in the Claude Console, or remove the mark with the API. The API request for EFS is the same as the one written up for zero data retention (ZDR).

These steps suit the museum group because it won't be served with ZDR. For a customer who will be, the mark stays.